Cox Communications' lead validation pipeline is a data product built on The Cube, the company's six-layer data architecture. It uses Claude to research and verify each sales lead, turning messy lists into clean, usable records. In Anthropic's case study of June 29, 2026, Cox reported that the cost to validate and enrich a lead fell by 86%, accuracy climbed from 18% to 97%, and each lead processed in under a minute.